Priyanka builds internal tools for a logistics firm. She codes in Cursor, sometimes switches to Claude Code, and keeps a Postgres database and a few SQLite databases for her projects. She wants an AI agent to look at the real tables while it helps her, and she wants to know what access it would have.

The supersql-agents skill in the Supersql plugin covers this setup. According to the plugin's Claude marketplace listing, the skill concerns agents working on a person's own Postgres and SQLite databases through the Supersql app on a Mac. Claude Code, Claude Desktop and Cursor connect through the app's local MCP server, the connection point the app provides on that Mac, and the access is read only. Both of Priyanka's tools are on that list. The Mac app is required, because Claude cannot reach her databases without it.